Background tasks could leave a `/goal` in Claude Code waiting with no end until version 2.1.234, released on August 17, 2026. That release introduced a check-in on the tasks once they had held up the goal for 30+ minutes. A user who does not want these check-ins can disable them by giving the value `0` to `CLAUDE_CODE_GOAL_CHECKIN_MINUTES`:

```
CLAUDE_CODE_GOAL_CHECKIN_MINUTES=0
```